**Why the MCP Inspector asks for confirmation of `NODE_OPTIONS` during an import**

Some environment variables alter what a command actually executes, and `NODE_OPTIONS` and `npm_config_registry` are two examples. When a server's MCP Registry `server.json` sets a variable of this kind, the MCP Inspector marks it as runtime control and requires confirmation before adding the server. The flag shows up alongside the exact command and all variable values in the launch preview, which the Inspector presents ahead of saving anything from a `server.json` import.